**Why "Send email" is a bad action**

A one-click button labeled "Send email" is too generic for the Claude Agent SDK email-agent demo. A label that names the customer, invoice, delay and amount is the goal: "Send payment reminder to ACME Corp for Invoice #2024-001 (15 days overdue, $5,000)". The templates behind such buttons are narrow too. A developer writes `send_payment_reminder_acme` for a user who deals with ACME Corp and avoids a general `send_email`, shaping every template around that user's vendors, teams, processes and workflows. The demo's Actions Specification (v2) calls these guidelines "Be Highly Specific" and "Templates are User-Specific".